Part 3 of the cold-start-interview skill in Anthropic's regulatory-legal plugin (claude-for-legal repository) covers the policy library and is allotted 2-3 minutes. In it Claude indexes the user's internal policies. The resulting library feeds two other skills, `/regulatory-legal:policy-diff` and `/regulatory-legal:gaps`. Every incoming regulatory change is diffed, that is compared, against the library to find which policies the change touches and who owns them.